Hitting the spend cap does not end a session in Claude Managed Agents, and neither its history nor its sandbox is lost. Work is suspended until the session budget is either changed or removed, at which point the platform picks the work up again on its own. A client recognizes this paused state by the status `idle` together with `stop_reason: budget_reached`.